Reggie, a US wedding photographer whose books are closed, writes only, "I need to sort out tax stuff." He could mean his own payment or the paperwork for the second shooters he hired.

To tell such requests apart, the tax-season-organizer skill in Anthropic's Small Business plugin has Claude read the message and context for keywords. Terms such as estimated payment, quarterly taxes, how much to set aside, safe harbor or Q1/Q2/Q3/Q4 point to the quarterly estimate. Terms such as 1099, 1099-NEC, year-end, contractors or W-9 point to year-end 1099 prep, the mode that lists contractors who may need forms.

Reggie's message contains none of these. When intent is ambiguous, the skill tells Claude to ask: "Are you looking at your estimated tax payment for this quarter, or are you preparing 1099s for your contractors — or both?"